One deprecation notice, dated January 21, 2025, leads to two different replacement models. Anthropic recommends `claude-sonnet-5-5` to anyone who used `claude-3-sonnet-20240229`, and `claude-opus-4-8` to anyone who used `claude-2.0` or `claude-2.1`. The old IDs stopped working on the Claude API and other Anthropic-operated platforms with their retirement on July 21, 2025, so a legacy script that still sends them gets a failed request. By name, those models are Claude Sonnet 3, Claude 2, and Claude 2.1.